The `user_templates` scopes are the four granular OAuth scopes for user templates in Zoom Contact Center's Users API. The Zoom plugin's reference file `granular-scopes.md`, in Anthropic's knowledge-work-plugins repository, assigns `contact_center:read:user_templates:admin` to both Get a user template and List user templates. It assigns `contact_center:write:user_templates:admin` to creation, `contact_center:update:user_templates:admin` to updates, and `contact_center:delete:user_templates:admin` to deletion.